A DevOps specialist moves his team from Claude Opus 5.5 to Claude Opus 5.6 in Claude Code on Google Cloud's Agent Platform. He never chose a region for the new model, yet its traffic lands in the region he once picked for the old one.

A fallback explains it. When `VERTEX_REGION_CLAUDE_5_6_OPUS` is unset, `VERTEX_REGION_CLAUDE_5_5_OPUS` applies to Claude Opus 5.6. Sonnet works the same way: with `VERTEX_REGION_CLAUDE_5_6_SONNET` unset, `VERTEX_REGION_CLAUDE_5_5_SONNET` applies to Claude Sonnet 5.6. There is one exception for both pairs. The 5.5 value does not carry over when it is global and `CLOUD_ML_REGION` has been set.

To give Claude Opus 5.6 its own region, he sets `VERTEX_REGION_CLAUDE_5_6_OPUS` explicitly, in his shell or under `env` in a settings file. Both 5.6 variables were added in Claude Code v2.1.354.